A property manager's tenant help bot needs to answer from a dozen how-to notes. The developer pasted them into the prompt for Claude as one long run of text, with no marker for where the parking note ends and the maintenance note begins.

Anthropic's pattern for grounding Claude in a knowledge base, a fixed set of reference entries, gives the notes a structure. All entries go in the prompt inside a `<kb>` tag, and each `<entry>` holds an `<id>`, a `<title>` and `<content>`:

```text
<kb>
  <entry>
    <id>1</id>
    <title>Request a repair</title>
    <content>1. Open the tenant portal
2. Click "Maintenance"</content>
  </entry>
  <entry>
    <id>2</id>
    <title>Get a parking permit</title>
    <content>Visit the leasing office.</content>
  </entry>
</kb>
```

In Anthropic's IT support example, which uses this layout, Claude's sample replies refer to entries by ID and title.